**`CLAUDE_CODE_TMPDIR` in Claude Code**

`CLAUDE_CODE_TMPDIR` overrides the temp directory that Claude Code uses for its internal temp files. With no override, the location is `/tmp` on macOS and `os.tmpdir()` on Linux and Windows. Claude Code adds a subdirectory to the path you supply: `/claude-{uid}/` on Unix and `/claude/` on Windows. Three places can set the variable, namely your shell, user settings, and managed settings. A value placed in project or local settings is ignored.

```bash
export CLAUDE_CODE_TMPDIR="/home/you/scratch"
claude
```